Active (legacy) is the lifecycle status of Claude Haiku 4.5. The model is still available, although it is no longer the current Haiku model; that role belongs to Claude Haiku 5.5, and Anthropic advises considering a migration to it. Alongside the status comes a retirement commitment: Claude Haiku 4.5 will be retired not sooner than October 15, 2026. The wording sets an earliest possible date and does not say that retirement happens on that day.